**Who sets the IdP endpoints in an MCP client**

Administrators need a way to configure the endpoints of the company's identity provider (IdP) in a Model Context Protocol (MCP) client that signs employees in and requests tokens through that IdP. The usual place is a setting that applies to the whole organization, as opposed to a per-user setting. Offering administrators this control is mandatory for any client that supports Enterprise-Managed Authorization, where the requirement is called support for organization configuration.